**Q: I assumed the Astravue App for Claude was read-only, basically a search box for my tasks. Is that right?**

No, it can write as well as read. The Astravue App's listing in the Claude marketplace says it gives you access to your Astravue workspace directly from Claude, where you can search, create and update three kinds of things: tasks, projects and spaces. The tool names bear this out, since `astravue_create_task`, `astravue_create_project` and `astravue_create_space` all make new items, and `astravue_bulk_update_tasks` changes existing ones. The listing attaches a condition to these changes: write actions are explicit and scoped to the work items you name.